**How to build a sample for comparing Claude models on cost**

A model comparison on the Claude API is only as good as the tasks it runs on. These steps produce a sample that reflects the real bill.

1. **Draw from your own traffic.** Per-token price lists do not predict how models rank. The unit to record is cost per completed task, with failed attempts and retries counted.

2. **Isolate the hardest tenth of the workload.** Typical tasks make all models look alike and flatter the cheapest one. The tasks a cheap model fails are the ones that determine spend, so the comparison belongs there.

3. **Check how concentrated the spend is.** Money gathers in the tail even with zero failures: Anthropic saw 2 of 20 problems in one research run account for 43% of the spend. This Python snippet measures the share from your own logs:

```python
costs = sorted(task_costs, reverse=True)  # task_costs: dollars per task
top = costs[: max(1, len(costs) // 10)]
print(sum(top) / sum(costs))
```

4. **Enter the larger model at reduced effort.** Effort is the setting, with levels such as `low`, `medium` and `high`, that trades cost for intelligence. On one Anthropic coding subset, a model charging double the token prices of the next tier down ran at `low` and tied that lower model at its default effort, for about 7% more per solved task.

5. **Watch for saturation at the top and weakness at the bottom.** Claude Fable 5.1 and the model one tier below it both largely saturate that subset, so the lower model at default effort equaled Claude Fable 5.1 for a fraction of the cost. The smallest model handled knowledge questions for a fraction of that second-tier model's per-question cost, with markedly lower accuracy.